**Q: I've got an experienced-dev question about the Agent SDK workshop. My sub-agent needs a bunch of tools. What format do the names take, and must I type every one?**

The `tools` field of the sub-agent's `AgentDefinition` takes a list of the tool names that sub-agent is allowed to use. In Anthropic's Agent SDK workshop (anthropics/agent-sdk-workshop, Python), those names follow the pattern `mcp__category__tool`: the `mcp` prefix, then the tool's category, then the tool itself, separated by double underscores.

Listing names one by one is optional. The workshop provides a helper, `_tools_for(...)`, for when you want to give a sub-agent entire tool categories. Use explicit names when the specialist needs only particular tools, and use the helper when it should get whole categories.